Shoppers at a board-game store each open their own chat with a recommendation helper, and all chats begin with the same instructions, tools and stock list. The instructions rarely change, while the stock list is refreshed weekly. Automatic prompt caching on the Claude API is already on, and the developer wonders whether to do more.

The next step is an explicit cache breakpoint, a marker placed by the developer, on the static prefix, which is the unchanging start of the prompt. It is called for in two situations: many independent conversations share the prefix, or the prefix's layers change at different rates. The store matches both.

Nothing dynamic may sit above that breakpoint, so a shopper's name or basket goes in the user turn. If the cache already reads well, no change is needed.